**How to Deliver a Canva Doc from a Small-Business Plugin Skill**

When an owner's stored output preference in Anthropic's small-business plugin is `canva`, a skill creates its deliverable as a Canva Doc through the Canva connector. The plugin's artifact style guide gives these rules.

**Check the connection.** If Canva is not connected on this run, say so and fall back to the visual artifact, the plugin's house-style HTML page. The deliverable must not be blocked.

**Reshape the content.** A Canva Doc accepts headings, paragraphs, bold, italics and lists, and nothing else. Rewrite every table as a list with one line per row, and leave out charts, images and links.

**Settle the brand kit.** On the first delivery to Canva, run `list-brand-kits` and ask the owner once which kit to apply, with none as a valid answer. Record the kit's name and id as the `Canva brand kit` line of the profile. On later runs, pass the saved id as `brand_kit_id` and do not ask again.

**Create the design.** Call `generate-design` with design type `doc`, verbatim on, and the full content in the query. That call returns candidates, not a design. Follow it with `create-design-from-candidate` on the first candidate, which returns the design id and link to hand back. Where the connector offers `create-design`, use it in place of those two calls. The policy is always a new design and never an edit of one that already exists.

**Name it.** Open a transaction with `read-design`, apply one `update_title` operation in `edit-design` using the page title, business and date, and then commit. Naming the doc this way keeps runs from colliding.